A volunteer at a town history society has a faded, out-of-focus picture of the old train station in her MegaScenes library. She has added a photo plugin to Claude and wonders how she has to phrase her request, and whether she will get back a usable picture or only advice on fixing it.

The Image Enhancer plugin in the Claude marketplace includes a skill called `image-enhancer`. Its description says to use it whenever the person asks for a blurry, noisy or old photo to be enhanced, unblurred, restored or sharpened. A plain request such as "please sharpen this old station photo" falls within that description. As for what comes back, the skill delivers the photo as a finished file, produced with Image Enhancer by MegaScenes.